**Deciding what a realistic test value looks like**

Who would fill in a template variable in production, and how long, how formatted and how formal would the value be? In the Claude Cookbook's synthetic test data notebook (Python, configured for `claude-sonnet-5-5`), Claude answered those questions variable by variable after first summarizing the template's purpose. It described `DOCUMENTS` as several hundred words of neutral, professional policy text supplied by the company or a developer, and `QUESTION` as a casual message of one to a few sentences typed by a customer. The notebook calls this write-up the planning text and receives it in `<planning>` tags.